**Get project details gave me 403 after a failed delete. Gone or not?**

*Compliance API, Claude Enterprise, project in the new projects experience. The final Delete project call never returned 200.*

You can't tell from that response. A 403 from Get project details doesn't show whether the project still exists. Make the check with a key that has the read scope (`read:compliance_user_data`) and covers the project's organization, then read the result this way:

| Response | Meaning |
| --- | --- |
| The project | It isn't deleted yet. |
| 404, when a read such as List projects returned the project just before the delete | It's usually gone. |
| 403, or any other 404 | Inconclusive. |

Reading the project right before you delete it is what makes a later 404 meaningful, and even then it means "usually."